**I've got the `anthropic` crate compiling, which is great, but I'm stuck on the next bit. How do I describe my prompt and fire it off to Claude?**

Wrap the prompt with `MessageParam::user(...)`, feed it to the `MessageCreateParams` builder, and await the call. Inside an async `main` returning `anthropic::Result<()>`, the Anthropic Rust SDK sends a Messages API request to `claude-opus-5-6` like this:

```rust
let client = Client::from_env()?;

let question = MessageParam::user(
    "What should I search for to find the latest developments in renewable energy?",
);
let params = MessageCreateParams::builder()
    .model(Model::ClaudeOpus5_6)
    .max_tokens(1000)
    .messages([question])
    .build();
let message = client.messages().create(params).await?;
```

The `.messages(...)` call receives an array, here holding one user message. Rust writes the model as `Model::ClaudeOpus5_6`, and the request ends in `.await?`. Import the three request types from `anthropic::types::messages`.